After hearing about new restrictions, a developer at a farm equipment rental company ran every script in his scheduling agent's sandbox. All of them passed, so he is about to close the ticket.

A clean run doesn't settle it. In Claude Managed Agents (beta), the Claude API restricts some calls from cloud sandboxes with `limited` networking, and some of the resulting errors reach sandboxes in stages. A call that works from his sandbox today might still need to move. Before December 14, 2026, the API accepts many of the restricted calls.

A better audit reads the code and asks what each Claude API call does and which organization owns its key. Scripts that create or update sessions, change memory stores through the API, or use another organization's key deserve attention even with passing tests. He moves the affected calls out of the sandbox.